**Q: We run Claude Managed Agents sandboxes on EKS. I figured I'd add my own stricter NetworkPolicy on top of the chart's to lock outbound traffic to a few destinations. Will that work?**

It will not. Kubernetes lets traffic through when any policy allows it, so a NetworkPolicy of your own cannot narrow what the `cma-sandboxes` Helm chart's `cma-sandbox-internet` policy already allows. That policy permits outbound IPv4 traffic to everything outside its excluded ranges.

Changing modes is not an option on EKS either. On every platform other than GKE, `publicInternet` is the only `egress.mode`. The hostname-based alternative, `fqdnGke`, is GKE-only and needs Dataplane V2, and the chart refuses it when `platform` is `eks` or `generic`.